**The demand-intake skill: thinking before drafting**

The litigation-legal plugin in Anthropic's claude-for-legal GitHub repository separates a demand letter into two jobs. The demand-intake skill, invoked as `/demand-intake`, does the first: it gathers context before any drafting begins. That context covers the parties, the facts, the basis for the claim, leverage, BATNA (the best alternative to a negotiated agreement) and privilege filters. The answers go into a structured file called `intake.md`, which a second skill, demand-draft, reads when it writes the letter.

The split follows from the skill's stated purpose. Drafting is downstream, in its view, and the value lies in the pre-writing, which forces the questions a careless letter skips. The skill names five of them: leverage, BATNA, downside tolerance, privilege filters and the actual audience. Its own verdict reads: "A demand letter sent without thinking about those is worse than no letter."

The skill is meant for a user who wants to prep a demand letter, run intake before drafting, or capture context for one of these:

- a payment demand
- a breach/cure notice
- a cease-and-desist
- an employment separation demand
- a preservation demand

Its arguments are `[title] [--full]`. The intake is adaptive: eight core questions are asked every time, and a further strategic block of questions is added when the demand is material or when the user passes `--full`. That flag runs the complete intake regardless of the materiality heuristics, and it exists for counsel who want the thorough version every time.